Reviewers at a parcel-locker startup caught their Claude Opus 4.7 agent going it alone in two ways: recommending a retry strategy unaided, and editing firmware configuration without a plan. Both times outside input would have helped.

The agent has the advisor tool (beta, header `advisor-tool-2026-03-01`), through which the executor model consults a stronger advisor model. Anthropic's Opus checkpoint block has one part for each gap. The first covers analysis-only answers and exempts simple factual lookups and arithmetic. The second requires a consult before the first state-changing action. Add both to the system prompt:

```text
Call advisor for design, architecture, and risk questions where you won't touch a file. If your response would be analysis or a recommendation with no other tool calls, call advisor first. That judgment call is exactly where a second opinion is highest-value. (This does not apply to simple factual lookups or arithmetic; those you answer directly.)

Hard rule: your first write_file, edit_file, or state-changing bash call on a task must be preceded by an advisor call in the same or an earlier turn. Read-only orientation commands (ls, cat, grep, find) are not state-changing. This is a checkpoint, not a difficulty judgment. It applies to one-line edits too.
```

The block can cause over-calling, so use it only after observing such skips.